`omitOfflineAccess` is an optional subfield of the `inferenceVertexWorkforceOidc` configuration, added for third-party (3P) deployments in Claude Desktop v1.17377.1 (2026-06-30). It was meant to be enabled when an identity provider rejects the `offline_access` scope. Enabling it had a cost: the app stopped refreshing silently and prompted the user to sign in each time the identity provider token expired.